A city government's IT administrator is planning a Claude assistant for residents. It will draw on a large collection of zoning codes and permit rules, field many questions a day, and mostly get narrow ones such as how tall a backyard fence may be.

This profile fits Retrieval Augmented Generation (RAG), the technique of splitting documents into smaller chunks and sending Claude only those relevant to each question. RAG works well for large documents or document collections where users ask specific questions that need only portions of the content. It requires preprocessing and a search mechanism, and that complexity pays off in three cases: when the content exceeds what fits in a single prompt, when faster responses are wanted, or when costs have to be managed across many queries. The city's project involves both large content and high volume.